**Once a server is behind the tunnel, is security fully handled?**

*Long-time infra person, reviewing a plan to reach an internal MCP server from Claude Enterprise through an MCP tunnel. The plan says "secured by tunnel" and stops.*

That line is incomplete. The security model for MCP tunnels in Claude Enterprise has two parts: what a tunnel protects, and what remains. Your review should address both, using the Security model reference for the breakdown.

Some boundaries are visible in the OAuth setup. A tunnel hostname accepts connections only from Claude. The authorization endpoint stays off the tunnel, because members' browsers call it. In **Tunnel OAuth configuration**, the token and registration fields accept only URLs under `tunnel.anthropic.com` or on the authorization endpoint's origin, because Claude sends the token exchange and client credentials to them.